# Dashboard specification: preserved-thinking health on the Claude API

When a request replays a `thinking` block, the Claude API runs a *prefix check*: the conversation before the block must be unchanged since the block was produced. This dashboard tracks failures of that check.

**Data source.** Read `input_transformations` from each response body, which requires the beta `thinking-binding-controls-2026-08-01`. That field is the contract for reporting drops. The diagnosis header is unpublished and best-effort, so a panel built only on it undercounts: a block can be dropped in a response that carries no such header.

| Panel | Shows | Reason |
|---|---|---|
| Replayed thinking | Blocks replayed in the run | Read this first, on every run. Opening requests replay nothing, short turns may return no thinking, and a harness that strips thinking leaves nothing to check. |
| First breaks | Conversations that broke, by turn | This locates the edit. |
| Stopgap exposure | Responses per session whose `input_transformations` has a `prefix_binding_mismatch` entry | This tracks sessions while `"drop_block"` is on. |
| Run mode | Header-only, `"error"` or `"drop_block"` | The modes answer different questions. |

**Rejected panel.** Entries per request is excluded. One stale block fails again on each later request, so the figure can only climb as conversations lengthen.

**Labelling run mode.** With the beta header alone, a request that gets no error has its failures recorded as `thinking_mismatch_allowed` and loses no blocks. Label that traffic as edit detection, which is useful in production. Only runs that set `block_binding.prefix_mismatch_behavior`, spelled exactly so because no other name is documented, may be shown as the cost of enforcement.